A coding agent that only edits and commits in a mounted repository can keep its built-in tools while losing web access through the two web tools. Claude Managed Agents advises turning `web_fetch` and `web_search` off unless the job needs the web. With the Python SDK, the developer enables the whole toolset by default and lists both web tools with `"enabled": False`, all within the `agent_toolset_20260401` entry:

```python
agent = client.beta.agents.create(
    name="GitHub Agent",
    model="claude-opus-5-6",
    tools=[{
        "type": "agent_toolset_20260401",
        "default_config": {"enabled": True, "permission_policy": {"type": "auto"}},
        "configs": [
            {"name": "web_fetch", "enabled": False},
            {"name": "web_search", "enabled": False},
        ],
    }],
)
```